Psychological safety should drive the line between public and private work, according to Anthropic's article on Slack's human-agent teams. Once genuinely sensitive material is walled off, it says, the main reason work retreats into direct messages (DMs) is discomfort with being seen mid-process, not secrecy. People should feel confident sharing rough drafts and half-formed questions in the open. As Slack's Jaime DeLanghe puts it, "you gain trust by giving trust."